About 2,500 Cox Communications employees, over half of them in non-technical roles, had adopted a tool for building their own agents as of June 29, 2026. Their agents stood apart from the enterprise systems built with Accenture, and the marketing team used the tool to fill gaps those systems left. To keep the work from turning into shadow IT, Cox applied guardrails and kept usage and spend openly visible. The tool was Claude Code, as Anthropic's case study of Cox recounts.